A freelance marketer named Tobias has a limited credit balance and a client with firm opinions. He wants to see where a three-clip ad is heading before anything is paid for.

For this, the narrative-arc reference of the QuickDesign skill (anthropics/claude-plugins-community repository) instructs Claude to surface the storyline in the plan summary. The storyline is one line per segment, each naming that segment's beat, or story step, and it is written before any prompts are drafted. An example is "Seg 1: pointing at the panda. Seg 2: hand drops, turns to camera. Seg 3: smiles, slight wave."

Showing it at that point lets the user okay or redirect the arc before generation burns credit. If Tobias knows that his client would dislike the ending, he can ask for a different third line while the video is still only a plan.